Set `ANTHROPIC_BASE_URL` to `http://127.0.0.1:8400` and the `ant` CLI talks to your self-hosted Claude Managed Agents Compose stack. Pair it with `ANTHROPIC_API_KEY` holding the server API key, which is different from your Claude API key:

```bash
export ANTHROPIC_BASE_URL=http://127.0.0.1:8400
export ANTHROPIC_API_KEY=$(grep '^CMA_SERVER__API_KEY=' .env | cut -d= -f2)
```

Don't run `docker compose up` in a terminal that has these variables. Compose would pass them to the server, which would then call itself instead of the Claude API.